Create Plugin (`POST /v1/organizations/plugins`), the Claude Plugins API call that uploads a new organization-owned Plugin, accepts one kind of credential: an Admin API key with the `write:plugins` scope. Its rate limit is 60 requests per minute per organization. That limit is not reserved for this endpoint, because every Plugins API request that creates, changes, or deletes something counts toward the same 60. The API is for Claude Enterprise organizations only, and it is unavailable where HIPAA readiness is enabled.